`text_editor_code_execution_tool_result_error` is the error object that can fill the `content` of a `text_editor_code_execution_tool_result` block in a response from the Claude API's beta Create a Message endpoint (`POST /v1/messages`). Its `error_code` takes one of five values: `invalid_tool_input`, `unavailable`, `too_many_requests`, `execution_time_exceeded` or `file_not_found`. A second field, `error_message`, is either a string or null.

```json
{
  "type": "text_editor_code_execution_tool_result_error",
  "error_code": "file_not_found",
  "error_message": null
}
```